**Cache reads on the fallback model's entry**

While inspecting `usage.iterations` after a Claude API refusal was retried on another model, a developer sees tokens reported as cache reads where cache writes were expected. The entry belongs to the fallback attempt, and the application did nothing to request the change. With server-side fallback (beta), the API makes this adjustment itself. It is not guaranteed to be sizable, since it can come to zero, and turns served by sticky routing never receive it. Its name is fallback credit.